# From Assistance to Delegation: Enterprise Use of Claude

AI can serve as a collaborative assistant, a pattern called augmentation, or it can be handed a complete task, a pattern called automation. Anthropic's 2025 Economic Index, which analyzed over 3.5 million anonymized Claude conversations, found that businesses leaned strongly toward the second. Automation patterns appeared in 77% of business API usage, well above the figure for consumer usage, which hovered around 50%.

The balance also moved over time. Directive conversations, those in which a user delegates a complete task, climbed from 27% to 39% over eight months. That marked the first time automation usage exceeded augmentation. The 2026 State of AI Agents Report, which discusses these results, does not settle on a cause. Improving model capabilities could be driving the change, or users could be learning to trust delegation. The report treats the direction as clear either way: enterprises are moving toward full task handoff.

Its summary is that enterprises are delegating, not collaborating. Companies embed AI into workflows as a workhorse and not necessarily as a thought partner. The report's own survey points the same way, with 97% of respondents expecting increased efficiency gains from their agentic deployments over the next 12 months.

Delegation had already reached substantial work. More than half of the businesses surveyed used AI agents for complex, multi-step workflows such as customer service resolution and employee onboarding. The report notes that such workflows often involve sensitive customer data, proprietary business logic and access to internal systems, which makes trusted, secure AI technology essential for production deployment.